**Labeling and keying RBAC groups in project usage reports**

A report that breaks project activity out by RBAC (role-based access control) group needs both a readable label and a dependable key. Get Project Usage (`GET /v1/organizations/analytics/projects`), a beta Claude API endpoint for Claude Enterprise organizations using a `read:analytics` key, supplies them separately when called with `group_by[]=rbac_group_id`. The dependable key is `rbac_group_id`. The label, supplied when names can be resolved, comes back null for a deleted group or an unresolvable name, and it lives in the field `rbac_group_name`.